**The ClickHouse plugin for Claude Code: contents and data access**

The Claude plugin marketplace lists a plugin named ClickHouse. It is a Claude Code plugin, and its listing names three bundled components: skills, rules and MCP (the Model Context Protocol). The skills cover ClickHouse best practices. The listing's one-line summary reads: "ClickHouse Claude Code plugin: skills (ClickHouse best practices), rules and MCP."

The plugin connects Claude to a user's ClickHouse Cloud databases. Once that connection exists, the user can browse four kinds of things: organizations, services, databases and table schemas. A table schema is the description of a table's structure, so browsing it shows how the data is laid out. The user does this browsing through natural conversation, which means asking in ordinary language.

Querying is a separate capability from browsing. With the plugin, a user can run SQL queries against their ClickHouse Cloud data, and those queries are read-only. A read-only query retrieves data and leaves it unchanged. According to the marketplace listing, running these queries gives "instant analytical answers." That phrase is the listing's own description of the result.

The two capabilities fit together in ordinary analytical work. Browsing shows which databases and tables exist and how they are structured, and a read-only query then answers a question about the data that those tables hold.